# Turning off models with `deniedModels`

Claude Desktop on third-party (3P) 20.10192.0 and later accepts a list called `deniedModels`. It turns off the Claude models that it names and leaves every other model available, including models that the provider adds later. Earlier versions don't recognize the key, so devices need the update before the list is deployed.

```json
{
  "deniedModels": ["opus"]
}
```

This configuration removes every Opus model. How far an entry reaches depends on its form:

| Entry | What it turns off |
|---|---|
| `opus`, `sonnet`, `haiku`, or `fable` | The whole family, later models included |
| A full version, such as `claude-opus-5-5` | That version, whatever date or provider prefix its ID carries |
| A main version only, such as `claude-opus-5` | Every 5.x version of that family |
| Any other text, such as a gateway routing alias | Only the model whose ID is exactly that text |

The last row explains a common slip. `Opus 5.5` is the name that the picker displays, not an ID or a family name, so it counts as other text and turns off no Claude model.

The value must be a list. If it is anything else, such as the bare string `"opus"`, every Claude model is off until the value is corrected.

Three places lie outside the key's reach: the Claude add-in for Microsoft 365, Claude Code in a terminal, and subagents on an SSH host where a launcher starts Claude Code.